**Q: Which mid-conversation settings quietly vanish when early messages get summarized?**

Three kinds, under on-demand compaction on the Claude API (beta `compact-2026-09-04`). They stop applying at adoption, the first request that replaces the summarized messages with the `compaction` block:

- Text instructions given in `role: "system"` messages.
- `tool_addition` and `tool_removal` blocks, unless the block has a `tool_changes` field, which carries them over.
- A per-message effort level.

This applies to items located inside the summarized messages. Re-declare the instructions and uncarried tool changes in a `role: "system"` message directly after the adopting request's new `user` turn. Effort reverts to the top-level `output_config.effort`, or the model's default, until a later message sets a level.